After years of writing C++ for games, Noor is new to Rust and has habits about indentation and braces that may not match the project she is patching, Anthropic's Rust client. She wants her code to look right before anyone reads it.

The Anthropic SDK for Rust (anthropics/anthropic-sdk-rust) defines its code style through two tools: rustfmt for formatting and Clippy for linting, which means automated checking of the code. The repository supplies two scripts that contributors run before submitting:

```sh
./scripts/format
./scripts/lint
```

Noor runs both `./scripts/format` and `./scripts/lint` before she opens her pull request. Following these code style guidelines is part of the pull request steps in the SDK's contributing guide.